During setup, a paralegal sees three different symbols beside her company's tools and wants to know what each means. She also plans to hook up Slack next week.

In the employment-legal plugin from Anthropic's claude-for-legal repository, the cold-start-interview skill reports every integration in one of three states:

- ✓ means connected (tested).
- ⚪ means configured but not verified. It is used when there is no way to probe the connector, and it comes with a one-line how-to for confirming in MCP settings.
- ✗ means not found. The report names the manual alternative that the feature falls back to and explains how to connect.

Once Slack is set up, she re-runs the setup command with its integration-check flag:

```
/employment-legal:cold-start-interview --check-integrations
```

That flag skips the interview, repeats only the connection check and rewrites the `## Available integrations` table in the plugin's config file.